**Can I just fire off all the tool calls Claude requests in parallel? My travel agent on the Claude API checks flights, checks hotels and then books.**

Parallelize the lookups, not the booking. When slow tools between model calls cause the wait, independent read-only calls are the ones to run concurrently. You can also start each one as it finishes streaming, cache repeated calls and add timeouts. The booking is different: it has side effects and depends on the lookups coming first, and tools with side effects or a required order need caution or should be left out of these changes. Near-instant tools aren't worth the work either, since they contribute little of the wait.